**A rejected request after deferring a toolset entry**

The Claude API rejects a request when the deferral flag is placed at the top level of a computer use or browser use toolset entry. An ordinary tool carries `defer_loading` directly on its definition so that tool search (Claude 4.5 and later models) can load it on demand, but these toolsets expect it one level down. The fix is to move the setting into the entry's `configs` object, once per member tool. The rule applies to `browser_toolset_20260801` and `computer_toolset_20260801`.